A contractor named Tomás builds a catalog screen of Claude models and notices that his request never brings back more than 20 entries. That number is the default page size of the Claude API's beta List Models endpoint, `GET /v1/models`. The optional `limit` query parameter changes it to anything from 1 to 1000 items per page.

To move between pages, the endpoint uses cursors, which are object IDs that mark a position in the list. Passing an ID as `after_id` returns the page right after that object, and passing it as `before_id` returns the page right before it. The response supplies `last_id` for the next page and `first_id` for the previous one.

```bash
curl "https://api.anthropic.com/v1/models?limit=100&after_id=$LAST_ID" \
    -H 'anthropic-version: 2026-10-21' \
    -H "Authorization: Bearer $ANTHROPIC_API_KEY"
```